**I'm writing test fixtures for our Claude Academy sync. Which fields should the mocks include?**

*I want a populated case and an empty one.*

The Admin API's enrollments response (Claude Enterprise only, not with HIPAA readiness enabled) puts records in `data` alongside a `next_page` field. A realistic populated fixture:

```json
{
  "data": [
    {
      "type": "academy_enrollment",
      "id": "acen_01HXYZABCDEFGH",
      "actor": {
        "type": "user_actor",
        "user_id": "user_01J3K4L5M6N7P8",
        "email_address": "sam@example.com"
      },
      "course_id": "acco_tk9do23ky8ac",
      "course_title": "Claude Code 101",
      "status": {
        "type": "completed",
        "completed_at": "2026-10-08T18:04:00Z"
      },
      "created_at": "2026-10-03T16:20:00Z",
      "updated_at": "2026-10-08T18:04:10.250000Z",
      "badge_issued_at": "2026-10-08T18:04:10Z"
    }
  ],
  "next_page": null
}
```

`actor` is the member, and `user_id` and `email_address` belong to the `user_actor` type; Anthropic can add other types. For the second fixture, leave `data` empty, which means that no enrollments count toward the organization.